**When does the account rule on Claude Haiku 5.5 thinking blocks actually bite? We're about to move some saved support conversations to a new, unrelated account and continue them there.**

Your plan is the one case where it does. Thinking blocks (the `thinking` content blocks in a response) from Claude Haiku 5.5 work only in the account that produced them or in an account linked to it. The restriction matters only when you store conversations and later replay them through a different account. Because your new account didn't produce those blocks and isn't linked to the account that did, the blocks won't work there. Replay each saved conversation through the account that produced it instead. Conversations that are created and continued within one account aren't affected by the rule.